**`allow_on_chats_and_sessions` and other additions in Anthropic PHP SDK 1.21.0**

`allow_on_chats_and_sessions` is a field of Project tag keys that the Anthropic PHP SDK added in version 1.21.0 on 2026-12-14. Two more changes shipped in that version. The client began adding the refusal category to its OpenTelemetry spans, and the API support began reporting automatic approvals of spend-limit increases.